`/privacy-legal:dpa-review` is a command in the privacy-legal plugin of Anthropic's claude-for-legal repository. It reviews a data processing agreement (DPA) against the team's playbook, which is the set of contract positions recorded in the team's practice profile during setup. The command auto-detects whether the company is acting as processor or as controller, and it flags places where the agreement deviates from the team's positions.

```
/privacy-legal:dpa-review
```